When planning how many recurring agent jobs to set up on Claude Managed Agents (beta), the number to keep in mind is 1,000 per organization. Anthropic support is the contact for teams whose plans go beyond that figure. The cap applies to scheduled deployments, the cron-driven objects created through the Deployments API.